# Maintainer's log: carrying one script through four model upgrades

This log follows a bash script that calls the Claude Messages API with cURL, and records what each model change required of the `thinking` field, the request setting that controls extended thinking.

**Starting point: a model older than Opus 4.6 and Sonnet 4.6.** The script asked for thinking with a fixed token budget:

```json
"max_tokens": 16000,
"thinking": {"type": "enabled", "budget_tokens": 4096}
```

Two limits apply to that number on these older models. It has a floor of 1024, and it has to be smaller than `max_tokens`. A budget of 16000 would break the second rule here, since equal is not allowed.

**Upgrade 1: Claude Opus 4.6.** On this model, and on Claude Sonnet 4.6, `budget_tokens` is deprecated but has not been removed. Adaptive thinking is the mode meant for both, so I opened a ticket to switch and then forgot about it.

**Upgrade 2: Claude Opus 4.7.** The forgotten ticket became a 400 error. The budget parameter no longer exists on Opus 4.7 and later, on Sonnet 5 and later, or on Fable / Mythos 5/5.1/5.2. The repair was one line:

```json
"thinking": {"type": "adaptive"}
```

**Upgrade 3: Claude Opus 4.8.** Nothing changed in the script. One of its code paths sends no `thinking` field at all, and on Opus 4.8, as on Opus 4.7, that path ran without thinking.

**Upgrade 4: Claude Opus 5.** The path with no `thinking` field changed its behavior although its body was otherwise identical. Opus 5 has thinking on by default, so an absent field is treated the same as `{"type": "adaptive"}`. I added a comment above that path to say that omission means "off" on Opus 4.7 and 4.8 and "adaptive" on Opus 5.